A junior engineer inherits a half-finished Mac app that is supposed to host Zoom calls. He has never touched this kind of integration and asks in what order he should read up on it.

The `zoom-meeting-sdk-macos` skill, part of the Zoom plugin in anthropics/knowledge-work-plugins, sets out a numbered "Start Here" path through nine supporting files:

1. `macos.md`
2. `concepts/lifecycle-workflow.md`
3. `concepts/architecture.md`
4. `examples/join-start-pattern.md`
5. `scenarios/high-level-scenarios.md`
6. `references/macos-reference-map.md`
7. `references/environment-variables.md`
8. `references/versioning-and-compatibility.md`
9. `troubleshooting/common-issues.md`

He begins with `macos.md`, then moves through the lifecycle workflow and architecture before looking at the example pattern for joining and starting meetings. High-level scenarios follow. The three reference files cover the macOS reference map, environment variables, and versioning and compatibility, and the last file deals with common issues in Zoom Meeting SDK work on macOS.